Grading an essay on a school's learning portal takes several steps: loading the rubric, asking Claude for feedback and saving the result. The developer already traces the "grade essay" step, but the Claude request shows up as an unrelated trace and has to be matched by eye.

OpenTelemetry spans, the records of individual operations, can nest. To connect Claude API spans to an application's own traces, call the Anthropic SDK from inside one of the application's spans. That yields three levels: the application's span contains the SDK span, and the SDK span contains the API span.

In Go, being inside the span means passing its context to the call:

```go
ctx, span := otel.Tracer("my-service").Start(ctx, "grade_essay")
defer span.End()
message, err := client.Messages.New(ctx, params)
```

Go also needs `otel.SetTextMapPropagator(propagation.TraceContext{})`; without it, API spans cannot join the trace.